The Dext connector for Claude, a read-only integration for accounting and bookkeeping firms, has a group of features called Portfolio. These list a firm's clients and filter them by five attributes: accounting integration, product, managed status, health score or next deadline. Portfolio also shows who manages what and who has access.